**Design note: streaming and session features for a C# agent front end**

*Context.* The planned front end uses the Anthropic C# SDK with Managed Agents and shows output incrementally as deltas, meaning partial updates, arrive. The SDK gained the relevant pieces over several 12.x releases, so the version pin decides what the design can use.

*Streaming.* Client support for `system.message` streaming events came first, in 12.31.0 (2026-06-24). Managed Agents event delta streaming was added in 12.34.0 (2026-06-30). A helper followed in 12.36.0 (2026-07-16): the session delta accumulator for `agent.message` previews. Threads delta streaming for Managed Agents arrived in 12.37.0 (2026-07-22).

*Agent and session setup.* Version 12.34.0 also brought Managed Agents agent overrides, reverse pagination, vault credential injection scoping, and agent and deployment webhook events. Model effort and initial session events were part of 12.37.0. Session budgets, the advisor tool, pinned inference location and skills auto-loading from GitHub were added in 12.40.0 (2026-08-07). A Managed Agents budget states its amount in cents, so "500" means $5. Managed Agents web search config and self-hosted sandbox memory came in 12.42.0 (2026-08-19).

*Optional pieces.* The `agent-memory-2026-07-22` beta header was added in 12.35.0 (2026-07-02), and support for MCP Tunnels in 12.36.0. Both predate the versions considered below.

*Decision.* The streaming work alone is satisfied by 12.37.0, because threads delta streaming is its latest dependency. Session budgets push the requirement to 12.40.0, and web search config pushes it to 12.42.0. The front end needs both, so the pin is 12.42.0 or later.